# Worked example: iteration limits and compaction in a Go SDK tool run

An agent built on the Anthropic Go SDK tool runner, the loop that passes messages between Claude and your tools, searches a site. It stops after 10 API calls and compacts, replacing its history with a summary, when input passes 100,000 tokens.

```go
runner := client.Beta.Messages.NewToolRunner(tools, anthropic.BetaToolRunnerParams{
	BetaMessageNewParams: anthropic.BetaMessageNewParams{
		Model:     anthropic.ModelClaudeSonnet5_6,
		MaxTokens: 1024,
		Betas:     []anthropic.AnthropicBeta{anthropic.AnthropicBetaCompact2026_09_04},
		Messages:  messages,
	},
	MaxIterations: 10,
})

for message, err := range runner.All(ctx) {
	if err != nil {
		log.Fatal(err)
	}
	if message.Usage.InputTokens > 100_000 {
		runner.CompactBeforeNextTurn(anthropic.BetaCompactionConfigUnionParam{})
	}
}
```

`MaxIterations: 10` guards against a runaway loop. Leaving it at the default of 0 would remove the limit, and only the model's stop reason would end the run. The `compact-2026-09-04` beta is listed explicitly because the runner does not supply it.

**Case A: the threshold is crossed mid-run.** Suppose the sixth message asks for tools and reports 104,000 input tokens. After those tools run, the loop yields the compaction response as an ordinary message. Its `StopReason` is `compaction` and its first content block holds the summary. It uses up none of the 10 iterations. Top-level `Usage.InputTokens` and `Usage.OutputTokens` both read 0, so a cost log must take the figures from `Usage.Iterations`. Calling `CompactBeforeNextTurn()` on this message would be ignored, so no second compaction follows.

**Case B: the threshold is crossed on the final turn.** Suppose the message over 100,000 tokens stops with `end_turn`. The runner compacts and then stops, so the last message the loop sees is the compaction response and not the answer.

**Case C: the call precedes the loop.** Scheduled before the first turn, the compaction becomes the first request, except when the runner starts by resuming a stopped turn.